Knowing a tool's name is not always enough to predict whether Claude Managed Agents will let a call through. A `write` call early in a session and another one later can get different treatment when the server also weighs each call's input and what the session contains up to that point. It may run one, deny another, or pause to ask your client for approval. This individual, server-side judgment is the `auto` permission policy, enabled with `"permission_policy": {"type": "auto"}`.